# How to Describe Sites and the Floor View in Claude for Manufacturing

In the Claude for Manufacturing plugin, the config profile is the Markdown file of plant settings that skills read at run time. These steps cover its site blocks and the optional entries behind the morning report's floor view.

**1. Start with a site block, even for one plant.** A single-site plant gets one block named `(default)`. Every skill then follows the same read path, and a second site can be added later without changing how the first is read.

**2. Restate only what differs.** Top-level values are shared. A value inside a `### Site:` block overrides for that site only, and anything left unstated is inherited. In the profile's example, Fairview is the default site and Brantford's block is short:

```markdown
### Site: Brantford

- **Timezone:** America/Toronto
- **Shift pattern:** two 12s - 06:00, 18:00
- **Production day starts:** 06:00
```

Brantford has its own timezone, shift pattern and day boundary, and it takes Fairview's vocabulary and capability.

**3. Add OEE thresholds if the plant has confirmed them.** This optional line, written either as a shared value or as a site override, sets the floor view's colours:

```markdown
- **OEE thresholds:** good at or above 75%, poor below 60% - confirmed by <name or role>, <date>
```

Without the line, the report applies those same defaults, good at or above 75% and poor below 60%, and states that they are not confirmed.

**4. Leave the floor layout to its owner.** The optional `### Floor layout - <site>` section is written only by the setup turn of the `daily-production-report` skill. That happens after the person confirms each machine, and the section takes the shape set out in `shared/contracts/floor-layout.md`.